**Two requirements that call for a different entrypoint**

Custom tools and non-default memory sync settings each change what a per-session sandbox should start with in self-hosted Claude Managed Agents (beta). If either applies, `ant beta:worker run` gives way to a small program written with the Python, TypeScript, or Go SDK. The spawn script keeps forwarding the same `ANTHROPIC_*` variables, because the new program reads them too. That program constructs an `EnvironmentWorker` and calls `handle_item()`, named `handleItem()` in TypeScript and `HandleItem()` in Go.